The `actor` field in a Claude Code Analytics API record identifies who performed the Claude Code actions. It takes one of two forms. A `user_actor` contains `email_address` and represents a user who authenticates through OAuth, which is the most common case. An `api_actor` contains `api_key_name` and represents a user who authenticates with an API key. An OAuth user appears in the JSON response like this:

```json
"actor": {
  "type": "user_actor",
  "email_address": "developer@example.com"
}
```